**Q:** In React, how do I keep a list of who has their camera on in a Zoom Video SDK for Web session as people switch it on and off?

**A:** Seed the list once, then follow events. The `VideoGrid` component in the video-rendering guide of the partner-built Zoom plugin for Claude starts with `client.getAllUser().filter(p => p.bVideoOn)` and subscribes to `peer-video-state-change` with `client.on`. A `'Start'` action adds the user from `client.getUser(payload.userId)` unless already listed, and any other action removes the user. Cleanup unsubscribes with `client.off`.

```typescript
useEffect(() => {
  setParticipants(client.getAllUser().filter(p => p.bVideoOn));

  const handleVideoChange = async (payload: { action: string; userId: number }) => {
    if (payload.action === 'Start') {
      setParticipants(prev => {
        const user = client.getUser(payload.userId);
        if (user && !prev.find(p => p.userId === payload.userId)) {
          return [...prev, user];
        }
        return prev;
      });
    } else {
      setParticipants(prev => prev.filter(p => p.userId !== payload.userId));
    }
  };

  client.on('peer-video-state-change', handleVideoChange);

  return () => {
    client.off('peer-video-state-change', handleVideoChange);
  };
}, [client]);
```